**Where to look: an administrator's guide to Claude API limit controls**

New administrators of a Claude API organization usually need four places. Three are pages in the Claude Console and one is an API.

**To cap monthly cost, open Spend limits** (`platform.claude.com/spending/spend-limits`). Find your organization's **Monthly spend limit**, click **Adjust limit** or **Set limit**, and type the new value. It cannot exceed the cap of your current usage tier. On the Build tier, where the cap is $1,000 USD, a limit of $600 is valid and $1,500 is not.

**To see current rate limits, open Rate limits** (`platform.claude.com/spending/rate-limits`). This page is also the route to the Custom tier: when the Scale tier's limits are too low, contact sales from here. On Claude Platform on AWS and on Claude Models on Google Cloud (Anthropic managed), look for **Request higher limits** on the page and use it if it appears.

**To judge how well prompt caching works, open Usage** (`platform.claude.com/spending/api-usage`). It shows the cache hit rate. Tokens read from the cache do not count toward the default input tokens per minute (ITPM) limit, so a low rate means throughput is being left unused. Ask developers whether they cache the content that repeats between requests:

- system instructions and prompts
- large context documents
- tool definitions
- conversation history

**To automate, use the Rate Limits API.** It lets code read the organization's limits and set limits for workspaces, which suits scripts that would otherwise depend on numbers copied from the Console.

When a team reports too little input capacity, check the cache hit rate before requesting an increase. Effective caching can raise actual throughput substantially while the rate limits stay where they are.